The signing-method menu in a solar-installer proposal tool's identity provider offers a long list, and the developer's favorite is EdDSA. Before choosing it for the tokens that authenticate the app to Anthropic, he needs to know what the receiving side allows.

For client assertions in Claude Platform OAuth (beta), meaning the provider-signed JWTs that identify an app, `auth.claude.com` accepts nine algorithms: `RS256`, `RS384`, `RS512`, `ES256`, `ES384`, `ES512`, `PS256`, `PS384` and `PS512`. The list is the same as the one in the Workload Identity Federation reference. Any other algorithm is rejected, which rules out his first choice. The HMAC algorithms `HS256`, `HS384` and `HS512` are refused as well, and so is `none`. He selects `ES256`.